A security analyst at a logistics firm is asked a simple question by her manager: who has been given access to one particular project? She knows the project's ID, and she wants the answer from a script instead of asking around.

The Claude Compliance API has an endpoint for this, named "List project collaborators". It lists the users, groups, and organization-wide grants on a project. The request uses the GET method, and the project's ID goes into the path in place of `{project_id}`:

```
GET /v1/compliance/apps/projects/{project_id}/collaborators
```

This suits her question because the listing is not limited to individual people. Groups appear in it, and so do grants that apply across the organization, so she sees those alongside the named users.